**Q: I've spent years building my own way of naming pages and laying out notes in Roam. If I let Claude write in my graph through the Roam Research connector, won't it just dump everything in some generic format?**

The Roam Research connector is designed to avoid that. According to its listing in the Claude marketplace, Claude loads a graph's guidelines at the start of work in that graph. Those guidelines include your naming conventions, your page structure and your recorded preferences. The stated purpose is that Claude's reads and writes match how you actually use Roam instead of imposing a generic format. The connector's tools include one named `get_graph_guidelines`.